`hostnameVerifier()`, like its companions `sslSocketFactory()` and `trustManager()`, is a client builder method in the Anthropic Java SDK for supplying your own HTTPS/SSL implementation.

```java
AnthropicClient client = AnthropicOkHttpClient.builder()
    .fromEnv()
    .sslSocketFactory(yourSSLSocketFactory)
    .trustManager(yourTrustManager)
    .hostnameVerifier(yourHostnameVerifier)
    .build();
```

The three `your...` variables are objects that the application provides. Most applications should not call any of these methods and should rely on the system defaults. Those defaults include special optimizations, and modifying the implementations can lose them.